**Why a tutorial project contains both halves of MCP**

Seeing a tool request leave an application and arrive at the program that runs it makes the interaction easier to follow. For that teaching reason alone, the example project in Claude Academy's course on Claude with Google Cloud's Vertex AI includes client code and server code side by side. Typical Model Context Protocol (MCP) work looks different: the developer builds either an MCP server, which provides functionality, or an MCP client, which lets an application reach that functionality. The combined layout is a demonstration and not the usual structure.